`transfer_labels.py` and `integrate_datasets.py` are two command-line scripts in the scvi-tools skill of Anthropic's Bio-Research plugin. The first performs label transfer with scANVI and takes a reference model directory, then a query file, then an output directory:

```bash
python scripts/transfer_labels.py ref_model/ query.h5ad results/
```

The second performs multi-dataset integration. Its output directory comes first, and the datasets follow it:

```bash
python scripts/integrate_datasets.py results/ data1.h5ad data2.h5ad
```